**Setting turns, model, tools and MCP config in Claude Code Action v1.0**

A turn limit, a model, allowed tools, disallowed tools and MCP configuration each had a separate input in Claude Code Action v0.x. Version 1.0 deprecates those five inputs and expresses each setting in CLI format:

| v0.x input | v1.0 flag |
| --- | --- |
| `max_turns` | `--max-turns` |
| `model` | `--model` |
| `allowed_tools` | `--allowedTools` |
| `disallowed_tools` | `--disallowedTools` |
| `mcp_config` | `--mcp-config` |

All five flags go into one input, `claude_args`.

```yaml
claude_args: |
  --max-turns 10
  --allowedTools Edit,Read,Write
```